**Listed does not mean complete**

Finding a session in `GET /v1/compliance/apps/sessions/local` does not promise its whole conversation. Individual messages may be marked unavailable, for instance because Anthropic's data-handling policies withhold the content. The reported start may also be later than the real one: a session in progress when capture began for the Claude Enterprise organization is dated from its first captured call in `created_at`. Sessions that had already finished by then never appear. The Compliance API's listing rule for local sessions is simply that at least one call was captured.